Claude Haiku 5.5 outscored Claude Haiku 4.5 on Anthropic's internal set of 79 scripted Claude Managed Agents tasks, which spans eight areas including memory, multiagent and long-context work. Each task got five attempts. At `medium` effort, Claude Haiku 5.5 passed 91% to 93% of attempts in three runs on October 8 and 9, 2026; Claude Haiku 4.5 passed 63% in one run on October 8. Claude Sonnet 4.6 graded the attempts, so pass rates depend on that grader, and the models were compared as served rather than at equal settings.